Webhooks are among the hosted features that a self-hosted Claude Managed Agents server leaves out: it sends no webhook notifications. Two mechanisms replace them. Clients follow a session by reading its event stream, which matches the event stream of the hosted Claude Managed Agents service. Workers, the processes that you deploy for an environment, poll for work instead of waiting to be notified.